A freelance reporter covering philanthropy wants three things for a story: charities to contact, a sense of where grant money is available, and recent developments in the field. He would prefer to ask in ordinary sentences.

The Candid plugin in the Claude marketplace addresses all three. According to its listing, the plugin brings "Candid's comprehensive nonprofit and funder data directly into Claude." The listing says that users can search millions of organizations, discover funding opportunities, and access expert knowledge and social sector news. Organization search matches his need for contacts, funding discovery matches the question about grant money, and the news and expert knowledge cover the background.

The method, as the listing puts it, is "all through natural conversation." He adds the plugin with the "Add to Claude" link at claude.com/marketplace/plugins/candid and then puts his questions to Claude in plain language.